# Questions About Changing the Release Workflows of claude-agent-sdk-python

The Claude Agent SDK for Python is published to PyPI as `claude-agent-sdk` by GitHub Actions workflows in the repository anthropics/claude-agent-sdk-python.

**What checks a pull request that edits the release machinery?**
Any pull request touching the build scripts, `pyproject.toml`, or the publish workflow triggers `build-wheel-check.yml`. It dry-runs the full build matrix and confirms, before merge, that each wheel contains the bundled Claude Code CLI.

**Which secret holds the PyPI credentials?**
None does. Publishing uses PyPI trusted publishing and needs no secret. The two secrets that releasing requires serve other purposes: `ANTHROPIC_API_KEY` covers changelog generation and e2e tests, and `DEPLOY_KEY` is an SSH key for pushing directly to `main`.

**What exactly does PyPI trust?**
The project on PyPI trusts `build-and-publish.yml`, the reusable workflow whose `publish` job uploads the files, running in the `production` environment.

**Do `publish.yml` and `auto-release.yml` have to be registered with PyPI too?**
They do not. These two workflows start manual and automatic releases and then call `build-and-publish.yml`. PyPI looks at the workflow that runs the upload job rather than at its caller, so the callers need no entry of their own.

**Which edits require action on PyPI as well?**
Three do: giving `build-and-publish.yml` a new name, moving the upload into another workflow, and moving the upload out of the `production` environment. Each needs the matching change on PyPI.